**Q: Zoom Linux bot, C++. Which callback gives me the combined meeting audio, and how does it reach the transcriber?**

`onMixedAudioRawDataReceived(AudioRawData* data)`. The Zoom plugin's Linux transcription bot guide, in the anthropics/knowledge-work-plugins repository, overrides this callback in its audio delegate to receive the meeting's mixed audio. The callback reads four values from `data` and passes them to the transcription client in one call:

```cpp
void onMixedAudioRawDataReceived(AudioRawData* data) override {
    uint32_t sample_rate = data->GetSampleRate();
    uint32_t channels = data->GetChannelNum();
    uint32_t buffer_len = data->GetBufferLen();
    char* buffer = data->GetBuffer();
    transcription_client.send_audio(buffer, buffer_len, sample_rate, channels);
}
```

The argument order is buffer, length, sample rate, then channel count. In the example, `transcription_client` is an `AssemblyAIClient` member of the delegate.